To save an afternoon, a developer at a solar-panel installer plans to reuse the signer that already covers the company's build servers, and to drop its file next to the current one. The service in question lets Claude read job-site schedules, and its server certificate came from the installer's own team.

For a Claude Enterprise MCP tunnel with a supplied server certificate, both shortcuts depart from the procedure. The new certificate authority (CA) should be dedicated to the tunnel. Create it in your certificate system as a self-signed root CA that meets all the tunnel's CA certificate requirements, save its certificate as `ca.crt`, and keep that file in a new directory.

The procedure uses two files with the same name. The old `ca.crt` supplies the fingerprint that you record first, and the new `ca.crt` is what you use to check the renewed server certificate.